gopls-lsp is a plugin kept in Anthropic's claude-plugins-official repository on GitHub, inside the `plugins` folder that holds plugins developed and maintained by Anthropic. Its job is to provide a Go language server for Claude Code. The plugin's README names three things that the language server offers: code intelligence, refactoring, and analysis. The server is gopls, and the README links to its documentation and to its folder in the `golang/tools` repository.